# Pre-send checklist for Messages API requests that carry async tool results

The Claude Messages API validates async tool usage up front. A violation such as a missing wait tool comes back as a 400 `invalid_request_error` before Claude is called. An application can run the checks below on any request whose `messages` hold a running result (a `tool_result` with `status: "running"`) or a late result (a second or later result for the same call).

- **Is the request headed for a batch?** Send it outside the batch. Batch processing has no async tool support, and the failure looks different there: a batched request with the wait tool or a `status` field on a `tool_result` block ends as an `errored` result rather than a 400.
- **Does each running or late result answer a custom tool that this request defines?** Only such calls may have those results. For any other tool the API returns a 400 error.
- **Does `tools` have an entry for the wait tool?** Without one, the error reads `a request with a running or late result needs an entry for the wait tool`, and declaring the wait tool fixes it.
- **Is the entry named `wait` actually one of your custom tools?** That entry doesn't satisfy the requirement. Give the custom tool another name, update its earlier calls in `messages`, and declare the wait tool afterward.
- **Is this a continue request on a message thread?** A continue request can't send `tools`, so a missing wait tool can't be supplied there. Replay the conversation in a new create request that declares it.